**`custom_id` in a Message Batch**

`custom_id` is a string ID that the developer creates for each request in a Claude API Message Batch. The developer supplies the value, and it must be unique for each request within that Message Batch, so two requests in the same batch cannot share one. The same field appears on each line of the batch's results file, where it serves to match a result to its request.